In the `/pre-meeting` skill of Anthropic's Claude for Financial Advisors plugin, Claude normally reports what it wrote to connected systems. When no portfolio was saved, a verbatim line replaces that report. If the advisor did not agree to the save: "[platform]'s risk and stress-test analytics aren't in this prep: they run only on a saved portfolio, and nothing was saved there without your OK." A parallel line covers a failed security search on the platform, where no position could be keyed. Either line stands alone, with no invitation to reconsider and no offer of anything that reads a saved portfolio.